**Folder layout of the Zoom plugin's `video-sdk/windows` skill**

The `video-sdk/windows` skill in anthropics/knowledge-work-plugins documents the Zoom Video SDK for Windows in four folders. `concepts/` holds the architecture pattern, the 5-level singleton hierarchy and Canvas vs raw data. `examples/` has working code for session join, video rendering, screen share subscription, YUV420 video and PCM audio capture, virtual camera and mic, cloud recording, the command channel, transcription, and Win32, WinForms and WPF integration with C++/CLI wrapper patterns. `troubleshooting/` covers the message loop, build errors and common issues. `references/` contains the API hierarchy with error codes, delegate methods and the official samples guide.